Hana is writing an alert that should page her team when a scheduled Claude agent fails to start. She built her test fixture from a placeholder response showing both an error and a session ID, and now her code has a branch for "failed but also started".

That branch is unnecessary. In real results from List Deployment Runs (`GET /v1/deployment_runs`, the Claude API's Managed Agents beta), exactly one of `error` or `session_id` is non-null, even though placeholder samples fill in both. A creation failure populates `error`, an object with a `type` and a human-readable `message`:

```json
"error": {
  "message": "message",
  "type": "environment_archived_error"
}
```

Here `environment_archived_error` means the deployment's environment was archived. On success, `error` is null and `session_id` is set. Hana can also pass `has_error=true` to receive only runs with a non-null `error`.